**`quota_auto_resume_disabled` (Notification type)**

`quota_auto_resume_disabled`, available in Claude Code v2.1.234 or later, is a `Notification` hook type that fires when Claude Code ends its wait for a claude.ai usage limit without continuing your task. The causes are:

- `autoContinueAtUsageLimit` was turned off, or the reset moved more than 24 hours away, during a wait Claude Code started on its own.
- The continued task kept hitting the limit.
- The continuation was blocked before it reached the model.

It doesn't fire when you press `Esc` or `Ctrl+C`, or pick **Don't continue automatically**.